**Migration memo: adding a Mythos model to a compacting research agent**

*Current state.* Our research agent runs on Claude Platform on AWS with Claude Opus 5.6. It relies on keep-tail compaction, a Messages API beta (header `compact-2026-09-04`) in which we summarize older messages and resend the latest turns word for word.

*Goal.* Evaluate Claude Mythos 5.2 with the same compaction logic.

*Finding 1: our platform lists no Mythos model for this feature.* On Claude Platform on AWS, the beta covers Claude Fable 5.2, Fable 5.1, Fable 5, Opus 5.6, Opus 5.5, Opus 5, Opus 4.8, Opus 4.7, Opus 4.6, Sonnet 5.6, Sonnet 5.5, Sonnet 5, Sonnet 4.6 and Haiku 5.5. That is fourteen models, and none belongs to the Mythos family.

*Finding 2: two platforms where we have accounts do list it.* Claude Models on Google Cloud (Google managed) and Microsoft Foundry (hosted on Anthropic) share one list. It holds all fourteen models above, from Fable 5.2 through Haiku 5.5, and adds Claude Mythos 5.2, Mythos 5.1 and Mythos 5, for seventeen in total. Either platform therefore lets us compare Opus 5.6 with Mythos 5.2 under the same compaction beta.

*Finding 3: Mythos Preview is a separate case.* A teammate asked to include Claude Mythos Preview in the comparison. Among all platforms that support keep-tail compaction, the Claude API is the only one that lists it, so neither Google Cloud nor Foundry covers that run.

*Plan.*

1. Leave production on Claude Platform on AWS with Opus 5.6.
2. Run the Mythos 5.2 evaluation on Google Cloud (Google managed).
3. Run the Mythos Preview evaluation, if approved, on the Claude API.